**`incomplete_content` when the last response stops mid-block**

`incomplete_content` holds output from a block that did not finish. With Resumable Messages, a Claude API beta for turns that span several requests, a last response that stops inside a block omits that block from `content`, so `content` can be empty. The partial output may be shown to the user, except when the stop is a `refusal`. The block's stream events are an alternative place to read it. An item in the field has this shape:

```json
"incomplete_content": [{ "type": "incomplete_text", "text": "An ind", "citations": null }]
```